**Overbreadth in the ip-legal cease-desist skill**

The cease-desist skill of Anthropic's ip-legal plugin (claude-for-legal repository) includes an overbreadth check when Claude assesses an incoming cease-and-desist letter. A demand is overbroad when it asks for more than the conduct warrants, for example all sales when only one channel touched the right. According to the skill, such demands weaken the sender's leverage and strengthen a counter based on §43(a)(1)(B) or unclean hands.